Claude Haiku 4.5 and Claude Haiku 5.5 differ in their compaction support. Compaction is the beta Claude Platform feature that summarizes older conversation context. Haiku 4.5 has it only in Managed Agents, where it is always on, and no platform lists Haiku 4.5 for the Messages API `compact_20260112` edit. Haiku 5.5 is the Haiku model listed for threshold compaction in the Messages API.